**Two Claude API projects landed on my desk: one needs an eval written from scratch, and the other came with an eval from the previous team. Do I need separate quality standards?**

One eval health checklist covers both, used in two ways. On the from-scratch project, each item is a construction requirement: the runner, grader and case set that you write should satisfy it by default, not after someone flags a gap. On the inherited project, the checklist is a verification pass that you complete before building anything on top of the eval. For both projects, run it once more before the first full paid pass and before round 1 of any hillclimb (iterative tuning against the score).